**Letting Claude change an open MCP App**

Suppose a user is looking at a shopping list rendered by an MCP App in Claude and types, "Add milk." For the on-screen list to gain that item, Claude needs a way to act on the interface while it is open. The MCP Apps feature that provides this is the app tool, a tool the developer registers in the app itself. Access varies: some organizations and some conversations don't have app tools, so a developer should check whether their organization has access and keep the app working without them.